`client.messages.create` in the Anthropic Python SDK takes a `thinking` argument that enables extended thinking, the deprecated budget-based mode. This call gives Claude Haiku 4.5 a 10,000-token budget within a `max_tokens` of 16,000. The loop then reads `block.thinking` from thinking blocks and `block.text` from text blocks.

```python
client = anthropic.Anthropic()
prompt = "A $120 jacket is 25% off. What do I pay with 8% tax?"

response = client.messages.create(
    model="claude-haiku-4-5",
    max_tokens=16000,
    thinking={"type": "enabled", "budget_tokens": 10000},
    messages=[{"role": "user", "content": prompt}],
)

for block in response.content:
    match block.type:
        case "thinking":
            print(f"Thinking: {block.thinking}\n")
        case "text":
            print(f"Answer: {block.text}")
```